**Worked example: a 325-second gap in a Go worker's timeline**

At 14:02:10 an agent calls an inventory lookup tool, and at 14:07:35 the call comes back as an error tool result. The session runs on Claude Managed Agents (beta, header `managed-agents-2026-04-01`) in a self-hosted sandbox. Its worker, the process that claims sessions and runs them on the team's own host, is built with the Go SDK. The lookup tool belongs to a wrapped MCP server, which the worker calls through an MCP client.

*Step 1: measure the gap.* From 14:02:10 to 14:07:35 is 5 minutes and 25 seconds, or 325 seconds.

*Step 2: match the number.* A Go worker has a tool call limit that fires after 325 seconds. That limit is the Go backstop for a wrapped MCP call that hangs while the MCP client has no timeout, so the gap points to a server that stopped answering.

*Step 3: inspect the client.* The team finds no timeout on its MCP client. Under that condition nothing converts the hang into an error tool result until the SDK's backstop fires.

*Step 4: compare with a sibling service.* Another team wraps the same server in a TypeScript worker, also without setting a timeout, and sees errors far sooner. Its backstop is a different mechanism: the default request timeout of the MCP SDK, which fires after about a minute.

*Step 5: fix it.* The Go team gives its MCP client a timeout shorter than 325 seconds, so a hung lookup no longer waits for the worker's limit.